Finding out the current date and time, adding a duration to a date, and setting a reminder are three abilities that a developer can give Claude through Python functions it is able to call. Such callable functions are known as tool functions. These three in particular are the worked examples in the Claude Academy course "Building with the Claude API," which starts with the one that reports the current date and time.